**Where does `cache_control` go on a browser or computer toolset?**

`cache_control` is a field of the toolset's `tools` entry, so `configs` is the wrong place for it: that option only switches members (individual tools) on or off. For Claude's beta browser and computer toolsets in the Python and TypeScript SDKs, this field and any other field of the `tools` entry are supplied when the instance is constructed, and they can't be changed later. The option to use is `tool_configs` in Python and `toolConfigs` in TypeScript.